**`text/html;profile=mcp-app`**

`text/html;profile=mcp-app` is the MIME type of an MCP App UI resource, the HTML that an MCP server provides for a host to render. It appears as `mimeType` in the `resources/read` reply, inside a `contents` entry that also holds the resource's `ui://` URI as `uri` and the HTML itself as `text`. Reading the quickstart server's dice view returns the following, cut off after the opening tags:

```text
data: {"result":{"contents":[{"uri":"ui://quickstart/dice","mimeType":"text/html;profile=mcp-app","text":"<!DOCTYPE html>\n<html><head><meta charset=\"utf-8\"> ...
```